**Q: I like staying on the keyboard. What's a quick way to get rid of the chat I'm in, in Claude Desktop?**

Open the command palette with `⌘K`, or `Ctrl+K` on Windows and Linux. Claude Desktop v1.19367.0 (2026-07-07) added the ability to archive or delete the current item directly from that palette. It covers four kinds of item: the current chat, project, task, or coding session. Both actions are offered, so pick archive or delete according to what you want. For instance, after finishing a coding session on Windows, press `Ctrl+K` and archive the session from the palette.